The Leadership section of a Model Context Protocol (MCP) group charter is a Leads/Facilitators table. Under SEP-2149, created 2025-01-15 and marked Final, the table records five items for each leader: Role, Name, Organization, GitHub handle and Term. Leads head Working Groups and Facilitators head Interest Groups. The requirements and responsibilities of leadership are defined in the SEP's governance rules (Sections 1.1 and 1.2), which apply automatically, so the charter does not need to repeat them.